# How to Route a Question About Your Claude for Work Account

Members of a Claude for Work plan (Team or Enterprise) have contacts inside their own organization for questions about their Work account. These steps show how to sort a question and where to send it.

1. **Learn who your Primary Owner is.** This is the person your organization has designated to manage its members' Work accounts.

2. **Send contract questions to the Primary Owner.** Your use of the account is governed by the agreement between Anthropic and your organization. If you want details of that agreement, the Primary Owner is the person to contact.

3. **Send questions about house rules to the Primary Owner as well.** Your organization may have written internal policies on how its Claude for Work plan is used. Not every organization will have them, so ask whether any exist and what they say.

4. **Send data privacy questions to the account owner or owners.** Anthropic encourages members who have questions about data privacy in a Claude for Work plan account to raise them with their organization's account owner, or owners if there are several.

5. **Treat feature availability as an organizational matter.** The set of Claude services and features open to you is determined by your organization, which may limit certain functionality.

A short message covers several of these at once: "I'm a member of our Claude Team plan. Could you share the details of our agreement with Anthropic, any internal policies on using the plan, and which features are limited for members?"